**Q: Coming from Claude Opus 5. A teammate moved from Claude Opus 5.5 to Claude Fable 5.2 without changing any thinking or `tool_choice` code, so I'm fine too, yes?**

No, your starting point is different. Every Claude Fable 5.2 request follows two Messages API rules: adaptive thinking is always on, and forced tool use through `tool_choice` isn't supported. Which ones break your code depends on the model you leave:

| Migrating from | Breaking rules |
| --- | --- |
| Claude Fable 5.1, Claude Mythos 5.1, Claude Opus 5.6, Claude Opus 5.5 | Neither |
| Claude Fable 5, Claude Mythos 5 | Forced tool use only |
| Claude Opus 5 or an earlier Claude Opus model | Both |

From Claude Opus 5, look for `thinking` set to `enabled` with `budget_tokens` or to `disabled`, and for `tool_choice` set to `any` or `tool`. Each returns a 400 error.